The QuickDesign CLI skill tells Claude what to do when a user asks for a UGC (creator-style) video and supplies no image of the avatar, the person who appears on screen. Before generating, Claude calls `AskUserQuestion`, the tool for structured choices, with three options: upload a creator headshot, pick from the QuickDesign avatar library of 5,000+ portraits, or proceed with a creator described in prose and accept the risk of a synthetic look. If the user gave only a brief, Claude recommends picking from the library.